The payment reminders that Claude drafts for Elena's photography studio are accurate but more formal than she would ever write. She has been softening each one by hand, week after week. The drafts come from `invoice-chase`, a skill (a set of instructions for one task) in the Claude Small Business plugin, which requires a Pro, Max, Ultra, Team or Enterprise plan.

Elena can change the skill itself. Any skill in the plugin can be updated at any time after she sees its output. She tells Claude what she would like done differently, for example a warmer tone in reminders, and Claude shows an updated version of the plugin. She must then save the plugin again to keep the change. Repeating this as she works makes the skills fit more closely how she wants outputs to come out.